A farm-machinery dealer's assistant calls a second model for hard diagnoses, filters a long tool list with keywords and trims lengthy chats with a script. The developer wants platform replacements and asks what each one leaves on Anthropic's servers.

The Claude Messages API has three matching features. The advisor tool (`advisor`) returns the advisor model's output in the API response and stores nothing server-side afterward. The tool search tool (`tool_search`) is run by Anthropic, searches the request's tool definitions in memory per call, and stores nothing after the response. Threshold compaction (`context_management`) compacts on the server, and its results are returned and round-tripped statelessly through the API response.

All three are eligible for zero data retention (Legacy ZDR and the beta EFS ZDR) in the Messages API. None is HIPAA eligible, so an organization with HIPAA readiness should not send protected health information through them.